A museum's browser-based guide redraws its answer box every time a fragment of Claude's reply arrives, and on visitors' phones the long answers about exhibits look jittery. Each tiny fragment triggers its own change to the DOM, the browser's live model of the page.

For web UIs that show a streamed Claude API response, consider buffering a few tokens before rendering, which avoids excessive DOM updates. With the TypeScript SDK, the server can relay the stream with `new Response(stream.toReadableStream())`, and the browser can rebuild it without an API key and batch the text:

```typescript
import { MessageStream } from "@anthropic-ai/sdk/lib/MessageStream";

const stream = MessageStream.fromReadableStream(res.body!);
let pending: string[] = [];

function flush() {
  answerBox.textContent += pending.join("");
  pending = [];
}

stream.on("text", (text) => {
  pending.push(text);
  if (pending.length >= 5) flush(); // batch size is the app's choice
});

await stream.finalMessage();
flush();
```

Here `res` is the server's response and `answerBox` is the page element. This relay forwards every event, thinking and tool calls included, so send only the text if visitors shouldn't see those.